**Copying is enabled, but my existing session doesn't have it**

*I turned on file copying for self-hosted Claude Managed Agents on Kubernetes and the Helm upgrade finished. The session I was testing with beforehand still isn't getting files copied. Shouldn't it pick up the change?*

No. A session that already has a sandbox is left without copying, even after you enable the feature. Start a new session to use it.

With copying active, files attached as session resources show up read-only under `/mnt/session/uploads`, and clients can download what the agent writes under `/mnt/session/outputs`. Use a fresh session to test either direction of this Files API feature, which is in preview on self-hosted servers.